**Worked example: booking dinner through PlaceCall**

This example follows one hypothetical request through PlaceCall, the Claude marketplace plugin that calls US businesses with an AI caller. A user wants a table for four at a restaurant on Saturday evening.

*Before dialing.* The user has the restaurant's phone number and a brief describing the booking. PlaceCall's listing states that no call goes out until the user has confirmed that specific number and that specific brief, so the user reads both and approves them.

*The opening of the call.* The restaurant picks up. As on every PlaceCall call, the first thing it hears is that the caller is an AI assistant and that the line is recorded.

*A question the brief didn't answer.* The host asks whether the party would prefer to sit indoors or on the patio. The user's request said nothing about seating. In a case like this, PlaceCall puts the question to the user in the chat. The user replies that the patio is fine, and PlaceCall relays that answer to the call.

*After the call.* Because this was a real outbound call made on the user's behalf, the user needs to know how it turned out. PlaceCall returns a structured result showing whether the task was completed, what the business said, and a transcript. Here the user can check whether the table was booked and read what the host said about the patio.